**One of our services calls Claude Opus 4.8 and another calls Claude Opus 4.6. They keep throttling each other, but aren't rate limits per model?**

Not for these two. Claude Opus 4.8, 4.7, 4.6, and 4.5 form the "Claude Opus 4.x" group, which has one set of limits for requests (RPM), input tokens (ITPM), and output tokens (OTPM) per minute. Traffic from both of your services draws on it. Opus 4.5 is deprecated on the Claude API.

The same sharing applies to Claude Opus 5.6 with Opus 5.5, Claude Sonnet 5.6 with Sonnet 5.5, and Claude Fable 5.1 with Fable 5. Any limit increase or workspace rate limit is also shared by the models in a group.